**Q: A perfectly harmless tool call in my Managed Agents session was denied under the `auto` policy. I assumed deny always meant the call was flagged as risky. Is there another cause?**

There is, and `reason_code` tells the two apart. In Claude Managed Agents (beta), the `auto` permission policy has the server judge each invocation, and a `deny` judgement currently has two grounds. "high_risk" means the invocation was judged high-risk. "indeterminate" means the server reached no judgement and did not hold the call for client approval, for example because your organization is out of credits or has reached a spend limit.

Look in the event's `evaluation.evaluated_permission.reason_code`. Either way, the call is not executed, and an error tool result is appended in its place. The registry of codes is open, so handle unfamiliar values too.